A line such as "Report at most five Nits per review" does not cap anything if it lives only in an included `SKILL.md`, and the same holds for an instruction to exclude findings. Claude Code's Code Review won't treat skill text as grounds for dropping findings or limiting nit comments on a pull request. Move such instructions out of the skill, either into the root `REVIEW.md` or into a file saved next to it and included with a line holding only `@` and the file name.